**Sonnet 5 is allowed as advisor, Sonnet 4.6 is not**

One executor (top-level request `model`) in the Claude API's beta advisor tool accepts `claude-sonnet-5`, `claude-sonnet-5-5`, `claude-sonnet-5-6` and even `claude-haiku-5-5` as the advisor named in the tool definition, accepts `claude-opus-4-6`, and still refuses `claude-sonnet-4-6` with a 400. Its other valid advisors are `claude-opus-4-7`, `claude-opus-4-8`, `claude-opus-5`, `claude-opus-5-5`, `claude-opus-5-6`, `claude-fable-5`, `claude-fable-5-1`, `claude-fable-5-2`, `claude-mythos-5`, `claude-mythos-5-1` and `claude-mythos-5-2`, for sixteen in total. That executor is `claude-opus-4-6`, which can therefore advise itself.